**Q: My script validates our external key with the Claude API, gets HTTP 200 and prints "key OK". That's enough to know the KMS key works, isn't it?**

No. An HTTP 200 from Validate External Key (`POST /v1/organizations/external_keys/{external_key_id}/validate`) can carry a failed result. Anthropic's example 200 response is itself a failure:

```json
{
  "error": "error",
  "status": "failure",
  "type": "external_key_validation"
}
```

Change the script to parse the body and read `status`. A value of `"success"` means that the encrypt/decrypt roundtrip against the configured KMS key succeeded. A value of `"failure"` means that the roundtrip failed or timed out, and the script should report the message in `error` instead of printing "key OK".